**Where does `fallbacks` go in the TypeScript SDK?**

*New to `@anthropic-ai/sdk`. I normally use `client.messages.create`. How should a Claude Fable 5.2 request look if Claude Opus 4.8 is meant to take over after a refusal?*

Server-side refusal fallbacks are in beta, so the call goes through `client.beta.messages.create` with a `betas` entry and a `fallbacks` array:

```typescript
import Anthropic from "@anthropic-ai/sdk";

const client = new Anthropic();

const response = await client.beta.messages.create({
  model: "claude-fable-5-2",
  max_tokens: 16000,
  betas: ["server-side-fallback-2026-07-01"],
  fallbacks: [{ model: "claude-opus-4-8" }],
  messages: [{ role: "user", content: "Review this network scanning script." }],
});
```

Should `claude-fable-5-2` decline on policy grounds, the Claude API re-runs the request on `claude-opus-4-8` inside this call. The fallback model can refuse too, so check `stop_reason`. The parameter is rejected by the Batches API, unavailable on Amazon Bedrock, Vertex AI and Microsoft Foundry, and not listed for Claude Platform on AWS.